**Q: Can a server-tool loop in the Claude Messages API just keep going indefinitely inside one request? I'm curious what happens if Claude needs lots of rounds.**

It can't. A server-tool loop has an iteration limit, and when the loop reaches it, the response ends with `stop_reason: "pause_turn"`. That value comes on a successful response, so it isn't an error.

To let Claude carry on, send the assistant content from the paused response back in your next request. This differs from `tool_use`, where your application runs a tool and returns a result.

If the request has Resumable Messages (beta) enabled, use the Resumable Messages steps for `pause_turn` instead of this standard handling.